**I want Claude to load a big table into a Python variable once and keep querying it in follow-up API calls. What has to be true for that?**

Three conditions must hold together for interpreter state, such as variable bindings, to carry across Claude API requests with the code execution tool:

1. The tool version is `code_execution_20260120` or later, which includes `code_execution_20260521`.
2. Programmatic tool calling is used, meaning code in the sandbox calls the request's other tools.
3. Each request reuses the same container, by passing back the `id` from an earlier response's `container` object.

Check the model too. Claude Haiku 4.5 accepts the newer tool types, but it has neither programmatic tool calling nor REPL state persistence, so they behave like `code_execution_20250825` there.